To confine where Code sessions begin and where their shell commands write, Claude Desktop uses a set of administrator-chosen folders called allowed roots. A session outside them is refused at start, and with a running sandbox, most files elsewhere can't be created or modified by shell commands. Files elsewhere remain readable to those commands, except where a `Read(…)` rule or `blockReadsOutsideWorkingDirectories` hides them. The allowed roots are the folders named in `allowedWorkspaceFolders`.